**`{"type": "any"}` as forced tool use**

`{"type": "any"}` is a `tool_choice` value in the Claude Messages API. It obliges Claude to call one of the provided tools, leaves the selection to Claude, and disallows a response without a tool call. It is a form of forced tool use, so Claude Fable 5.2 and 5.1, Claude Mythos 5.2 and 5.1, Claude Opus 5.6 and 5.5, and Claude Sonnet 5.6 and 5.5 reject it with a 400 error whatever the thinking settings. Other models, such as Claude Opus 5, accept it, except with manual extended thinking (`thinking: {type: "enabled"}`), which returns an error.

```python
tool_choice={"type": "any"},
```